**We've had AI integrations drag on for months. How long did it take Fountain to get Claude working?**

A couple of weeks to a working prototype, according to Will Jensen, Senior Director of Strategic Projects at Fountain, the frontline workforce management platform. In Anthropic's case study Jensen said: "Implementation was fast and straightforward. We were able to get a working prototype live within a couple weeks and quickly expand to production use shortly after." Jensen also said that Claude's performance reduced the need for complex prompt engineering or fallback systems, a comment about Fountain's own experience that names no specific model version.